**Comparison: consent entries and contract entries in the integration-management tracker**

Consent tracking and contract assignment at scale are two of the functions of the integration-management skill, the post-closing M&A tracker in the corporate-legal plugin of anthropics/claude-for-legal. Its other functions are a phased workplan and weekly status reports, and users reach it with phrases like "consents outstanding" or "contract assignment". Consents and contracts are stored in different structures.

| | Consent entry | Contract entry |
|---|---|---|
| Sample id | `CON-001` | `C-001` |
| Grouping | `required_consents` and `desired_consents` | `tier_1` through `tier_4` |
| Built by | `--init`, which reads the purchase agreement | `--contracts`, which imports, tiers and classifies a list |

**Consents.** What matters here is whether the purchase agreement (PA) names the consent in its Required Consents schedule. A named consent is marked `required_consent: true`, and only consents marked that way carry a `pa_deadline`. The six status values are `not_started`, `outreach_sent`, `in_negotiation`, `obtained`, `waived` and `refused`.

**Contracts.** Each contract receives a tier. Tier 1 is a Required Consent, tier 2 is a material contract that requires consent, tier 3 has a change-of-control (CoC) provision, and tier 4 auto-assigns. A separate field, `assignment_mechanism`, classifies the contract as `auto-assign`, `consent-required`, `coc-provision` or `silent`. The tracker also records where the list came from: `repository`, `manual-upload` or `disclosure-schedule`.

The two structures overlap on the idea of a Required Consent, which defines tier 1 and appears as a field in contract entries too:

```yaml
  tier: 1   # 1=Required Consent, 2=material+consent-required, 3=CoC, 4=auto-assign
  required_consent: false
  pa_deadline: "[YYYY-MM-DD or null]"
```